# The `name` field in Agent Skills

`name` is a required field in the YAML frontmatter of an Agent Skills `SKILL.md` file. Its value has to satisfy five rules:

- It is 1-64 characters long.
- It uses only lowercase alphanumeric characters (`a-z`, `0-9`) and hyphens (`-`).
- It neither starts nor ends with a hyphen.
- It has no consecutive hyphens (`--`).
- It matches the name of the parent directory, the folder that holds `SKILL.md`.